Gabriel is an Owner of his company's Claude organization. Employees keep asking him which option to pick when Claude requests access to their calendars or inboxes in a channel, and he has been answering with a pinned message that few people read.

On the Enterprise plan, he can narrow the choice itself. Claude Tag shows a private prompt before using someone's personal connectors, the tools they set up in their own Claude account, where this is available to the organization. The prompt offers Allow (Claude posts directly after a check for sensitive-looking responses, which can miss things), Allow with review (the person approves every response before it posts), and Don't allow. An Owner can remove one of the two Allow choices. If Gabriel removes Allow, employees choose between Allow with review and Don't allow.